**Window overlap in Claude for Manufacturing**

Claude for Manufacturing's shared guidance, `absent-is-not-zero.md`, states that "windows that do not overlap cannot be joined," where a window is the period of time a dataset covers. Its example is a production export covering 1–31 August and an ERP pull covering 1 August–3 September, which will manufacture mismatches out of nothing. Skills in the Anthropic plugin are told to check window overlap before anything else, because it explains most large mismatch counts.